**I'm building a catalog page and want our official company plugins without everybody's personal ones mixed in. Is there a filter for that?**

Use `owner_type`. On List Plugins (`GET /v1/organizations/plugins`) in the Claude API, which is available to Claude Enterprise organizations, this optional query parameter takes one of two values. `organization` selects Plugins in the organization's plugin marketplaces, and `user` selects Plugins in members' personal plugin marketplaces. Your catalog needs the first:

```bash
curl "https://api.anthropic.com/v1/organizations/plugins?owner_type=organization" \
    -H 'anthropic-version: 2026-10-21' \
    -H "Authorization: Bearer $ANTHROPIC_API_KEY"
```

Without the parameter, both kinds are listed together.